**Unconstrained product (Cyber Verification Program)**

An unconstrained product is the third external use type in Anthropic's Cyber Verification Program (CVP), after managed services and constrained products. It covers any other customer-facing product, such as one where customers can prompt the model. Approval for unconstrained products is not yet available. The two types that are accepting applications are managed services, where staff operate Claude and deliver reviewed work, and constrained products, where customers can't direct the model or see its raw output.